Two curators at a museum respond to the same loan request within seconds, one approving and one refusing. Which answer should the collections app obey?

For a Claude Managed Agents session, the reference Python loop obeys the first `user.tool_confirmation` that the server has processed, whoever sent it. A confirmation lacking `processed_at` is merely queued and may still be dropped by the server, so it is skipped.

```python
if event.type == "user.tool_confirmation":
    if not event.processed_at:
        return
    states.setdefault(event.tool_use_id, event.result)
```

`states` maps call IDs to decisions, and `setdefault` keeps later answers from overwriting the first. A script that can use an API key, a Claude API access token or a self-hosted worker's cloud credentials could approve its own call this way. Keep those away from it, or record the user's answer before sending and run an `ask` call only when that record allows it.